Pending tool calls on a subagent's thread can all be closed in one step in Claude Managed Agents (beta). While the thread is blocked on `requires_action`, each call can be ended with the error result "Tool execution was interrupted before completion. Please retry.", after which the thread reports `session.thread_status_idle` again and gives `stop_reason: end_turn`. No model sampling takes place along the way. The event that produces this outcome is `user.interrupt`, sent with the thread's ID in `session_thread_id`.